**Look up a single plugin version in Python**

*Beginner question: I don't want the whole version history, only one entry. Which method?*

Call `versions.retrieve` in Anthropic's Python SDK. The version goes first as a positional argument, either a version ID or the string `latest`, and the plugin is given by keyword:

```python
client = anthropic.Anthropic()

version = client.organization.plugins.versions.retrieve(
    "latest",
    plugin_id="plugin_01Hq3vX8kZcN2mB7pR4tY9wL",
)
print(version.id, version.manifest_version)
```

A plugin version is an immutable snapshot of a plugin's files from one upload, and the result includes fields such as `id` and `manifest_version`. This is part of the Plugins API for Claude Enterprise organizations, and it needs an Enterprise Admin API key with the `read:plugins` scope.